**Controlling a browser from Claude Code**

Driving a browser directly from Claude Code, Anthropic's terminal-based coding tool, became possible with release 2.0.72. The capability operates together with a Chrome extension, whose address is https://claude.ai/chrome. In the changelog entry for that release, the feature carries a beta label and is named Claude in Chrome (Beta).